# Scenario architecture in the dcf-model skill

The dcf-model skill, part of the model-builder plugin in Anthropic's anthropics/financial-services GitHub repository, instructs Claude on building discounted cash flow (DCF) valuation models in Excel. Its scenario design has three layers: blocks that store assumptions, a selector that picks one block, and a consolidation column that passes the chosen values to the projections.

**The blocks.** Bear, Base and Bull cases each get their own block with three required parts. A merged section header row comes first, for example "BEAR CASE ASSUMPTIONS". Beneath it sits a column header row listing the projection years (FY2025E, FY2026E and so on). The data rows follow. The skill calls the year row mandatory, because without it a user cannot match an assumption to its year.

In the skill's template, Revenue Growth (%) and EBIT Margin (%) have a value for each of FY1 through FY5, while Terminal Growth and WACC (the weighted average cost of capital, used as the discount rate) each have one value per scenario.

**The selector.** One cell, such as `$B$6`, holds 1 for Bear, 2 for Base or 3 for Bull.

**The consolidation column.** Typically placed in the next column to the right of the blocks, it contains INDEX formulas that read the selector and return the matching scenario's value:

```
=INDEX([Bear FY1 growth]:[Bull FY1 growth], 1, $B$6)
```

Projections read from this column only. First-year revenue, for instance, is written as:

```
=D29*(1+$E$10)
```

Here D29 is the prior year's revenue and `$E$10` is the consolidation cell for FY1 growth. According to the skill, this arrangement is cleaner than placing IF statements in every projection formula, and it makes it much easier to audit which scenario's assumptions are active.